**Q: I'm sorting our Claude Opus 4.1 to Claude Opus 5.6 tickets into "required" and "recommended." We use the text editor tool and `code_execution_20250522`. Where does each go?**

A: The text editor ticket is required. Claude Opus 5.6 accepts only `text_editor_20250728`, declared with the name `str_replace_based_edit_tool`, so an earlier version such as `text_editor_20250124` has to be replaced. Include removing any code that uses the `undo_edit` command in that ticket.

The code execution ticket goes under recommended. If you use `code_execution_20250522`, upgrading to `code_execution_20260521` is something to consider as part of the same migration.